**Get Slack Channel (Claude API, beta)**

Get Slack Channel is a beta organization endpoint of the Claude API, in the Claude Tag group. It retrieves a single Slack channel that has been set up for Claude Tag, and it returns that channel's settings along with it. The method is GET, and the last segment of the path is the channel's identifier:

```
GET /v1/organizations/claude_tag/slack_channels/{id}
```

One call covers one channel, the one named by `{id}`.